Two limits come with Claude Tag read-only mode, the organization setting that refuses most manual Claude Tag changes in claude.ai and Slack. First, people can still widen Claude's access through the changes it allows to Claude Tag Bundles, which give Claude access to things such as repositories. Second, some refused changes have no endpoint in the Claude Tag API (beta, for Claude Enterprise organizations only), so an organization owner must turn the mode off to make them.